**Q: I need to swap the secret on one Claude Tag credential and delete another, but the second one has no remove option. What's going on?**

Open the connector from the **Claude's connectors** tab and find the **Access from** table. The **⋮** menu on a credential's row offers **Edit**, **Rotate secret**, and **Remove credential**. Use **Rotate secret** for your first task; it's available only where the credential type supports it.

For the missing option, check the table's **Set by** column. It reads **Here** for a credential added directly, or it names the bundle when a bundle on the **Bundles** tab holds the credential. A credential whose **Set by** column names a bundle has no **Remove credential** on the connector's page. Open that bundle's page and remove the credential there.